A spread from 0.825 to 0.833 in mean F1 is all that separated three orchestrator models on Anthropic's internal defect-search benchmark on Claude Managed Agents, while cost per run ranged from $139 to $172. The cheapest was Claude Opus 5.5 (0.831, $139), followed by Claude Fable 5.2 (0.833, $165) and Claude Fable 5.1 (0.825, $172), all at `high` effort. The choice of orchestrator mattered little here, where the subagents were always Claude Sonnet 5.5. Without any orchestrator, Claude Sonnet 5.5 cost $103 and scored lower than all three, at 0.760.